Stating a preference as observable behavior keeps unexamined bias toward certain applicants from hiding inside a vague label. An owner who wants an independent field worker could write "Has worked in a small team without a dispatcher, self-directed on route." Wording of that kind, capturing what the owner really means, is what the hiring-screener skill in Anthropic's Small Business plugin substitutes for "Culture fit," a phrase its rubric reference refuses to count as a criterion.